During a migration, Noor adds the new cluster's address block to her organization's accepted list, sees a `200`, and switches traffic over a minute later. Requests from the new cluster are refused, while the retired cluster still gets through.

This is expected with the Replace IP Allowlist endpoint of the Claude API, `POST /v1/organizations/ip_allowlist`. A change normally applies within about 15 minutes and can take longer. Until it does, a removed range can still be accepted and an added range can still be refused. Noor should add the new range first and wait before moving traffic to it, treating 15 minutes as the usual time and not a guarantee.

The IP Allowlist API is in beta for Claude Enterprise and Claude Console organizations, and each request carries `anthropic-beta: admin-ip-allowlist-2026-10-22`.